Promptfoo, the tool that runs the evaluation suite in the claude-cookbooks summarization guide from Anthropic, needs node.js and npm installed on the system before it can be used. There are two ways to get it running: install it with npm, or run it directly with npx. The guide takes the second route, so its commands begin with `npx promptfoo@latest`, as in this one for viewing results:

```
npx promptfoo@latest view
```